# Local reset times and cleaner errors behind a Claude apps gateway

A spend limit error that reads "resets 4pm (America/Los_Angeles)" is stating the reset in the user's local time. A sign-in limit message in Claude Code or on the `/device` page leaves out the names of gateway settings, so the gateway's own log is where those names are found. An error message that shows the gateway's address omits any user name or password. These three Claude apps gateway behaviors came from Claude Code 2.1.321, released November 9, 2026.